When a contract is signed in a landscaping company's hiring app, the new project manager should receive an email to join the company's Claude Enterprise organization without anyone lifting a finger. The Admin API does this with `POST /v1/organizations/invites`.

The request passes an `email` and a `role`, and the only accepted roles are `user` and `managed`. The call itself sends the invitation email. The app doesn't pick a deadline: the server assigns `expires_at` and returns it on the invite. In Python, with an Enterprise Admin API key that has `write:members`:

```python
import anthropic

client = anthropic.Anthropic()

invite = client.organization.invites.create(
    email="newhire@example.com",
    role="user",
)
print(invite.status, invite.expires_at)
```

Choosing `managed` also requires `write:rbac_groups` on the key. One check comes first: an organization whose identity provider provisions users automatically, through JIT or SCIM, cannot create invites through the API.